The Wingify plugin for Claude, which its marketplace listing says helps teams manage testing campaigns, includes tools for creating and copying those campaigns. `create_ab_campaign` creates an A/B campaign, `create_split_url_campaign` creates a split URL campaign, and `clone_wingify_campaign_tool` clones a Wingify campaign. Alongside these three sits `calculate_sample_size_tool`, named for sample size calculation. The two create tools are written without the `_tool` suffix that the other two carry.